**Checking which AWS region Claude Code is using**

Several places can supply the AWS region for Claude Code on Amazon Bedrock, including environment variables, the active AWS profile, and a fallback of `us-east-1`. You can view the outcome from inside Claude Code. The display includes the region in effect, and in two cases it adds the origin: when the value was read from your AWS config files and when the default fallback applied. The command that prints this information is `/status`.